**Stuck on an older SDK but wanting server-evaluated tool calls**

How to proceed depends on the language. A project below Go 1.72.0, Java 2.63.0, PHP 0.48.0 or C# 12.48.0 lacks the policy type, and its choices are upgrading or building the Claude Managed Agents request through cURL or `ant`. Ruby, TypeScript and Python code passes a plain hash, object literal or dict. An older Python or TypeScript release will not type-check the value, though the wire API takes it anyway. The value in question is the `auto` permission policy:

```json
{"type": "auto"}
```